Retries are generous in the job queue of a restaurant-rota assistant: any failed network call is sent again, unchanged, after two minutes. One morning a token refresh times out and is replayed. A bistro's billed requests are refused soon afterward, and nobody at the bistro was told.

The assistant uses Linked billing, the beta Claude Platform OAuth feature that bills requests to a customer's Claude organization. Under Linked billing, a back end that reuses a refresh token more than 30 seconds after the token's first use ends the customer's connection. A two-minute retry is well past that window. Anthropic sends the customer no email in this case.

The developer should exclude token refreshes from the delayed retry, so that no refresh token is sent again more than 30 seconds after its first use. The bistro can be linked again with the same profile.